An API key or a database URL can reach a Claude Code plugin's Model Context Protocol (MCP) server from the shell of the person running it. The configuration refers to each shell variable by name in an `env` block:

```json
{
  "env": {
    "API_KEY": "${MY_API_KEY}",
    "DATABASE_URL": "${DB_URL}"
  }
}
```

Every variable that the plugin requires should be written up in its README. Both the example and that best practice come from the mcp-integration skill in the plugin-dev toolkit, which calls these values user environment variables.